**Q: I'm brand new to the Anthropic Python SDK. Which method do I call to send a request to the Messages API, and what do I get back?**

Call `client.messages.create(**params)`, where `client` is your SDK client object and `params` holds the request parameters as keyword arguments. The method sends an HTTP POST to `/v1/messages`, and its return value is a `Message` object.

```python
message = client.messages.create(**params)  # POST /v1/messages, returns Message
```

If you inspect network traffic while debugging, a POST to `/v1/messages` is the request this call makes. When you add type hints to your own functions, `Message` is the type to expect from `client.messages.create`.